**Our approvers sometimes disappear for a long weekend. If a Claude Managed Agents session on Amazon Bedrock is waiting for tool approval, when does it time out? Can we batch the approvals on Monday?**

The wait never times out. In the Amazon Bedrock beta, a session with a waiting tool call stays that way until your client either responds to the confirmation request or interrupts the session.

A long pause still carries a risk. On Amazon Bedrock AgentCore Runtime, which gives each session its own container, the wait can last longer than that container does, and longer than the files inside it.

You can't bundle approvals into one request. Each confirmation has to be sent in a request of its own.